**Q: The Claude Agent SDK code review notebook only walks through one pull request. Where's the complete application?**

The full app is `pr-review-crew`, which lives in the anthropics/claude-quickstarts GitHub repository at https://github.com/anthropics/claude-quickstarts/tree/main/pr-review-crew. It is separate from the notebook, "Unblocking code review with the Claude Agent SDK", which sits in anthropics/claude-cookbooks and follows one pull request through finding, proving and patching bugs. The app in claude-quickstarts includes triage, a skeptic, review, repair and a GitHub Actions workflow. Mind the spelling when searching, because the cookbook directory is `pr_review_crew` with underscores and the quickstart is `pr-review-crew` with hyphens.